# The life of a local scheduled run in Claude Code Desktop

A local scheduled task is a saved set of instructions that the Claude Code Desktop app runs on your own machine at set times. Four mechanisms decide when a run actually begins.

The first is polling. While the app is open, it looks at the schedule once a minute. When a task is due, it launches a fresh session, which is independent of any session you opened by hand.

The second is staggering. A task begins a few minutes after its nominal time so that API traffic is spread out. This offset is deterministic rather than random: a given task lags by the same amount on every run.

The third is availability. Nothing fires unless the app is running and the computer is awake, and a scheduled time that passes during sleep is skipped. The **Keep computer awake** switch, found in **Settings > Desktop app** or **Settings > This computer > System**, stops the machine from idling into sleep. It does not cover a closed laptop lid, which still sends the computer to sleep.

The fourth is catch-up. At app start and at wake, Desktop examines each task for runs missed within the last seven days. Where it finds any, it starts exactly one catch-up run, standing in for the most recently missed time, and drops the older ones. A notification tells you that a catch-up run has started.

Consider a daily dependency check on a laptop that stays shut for six days. Six scheduled times are skipped. When the laptop wakes with the app open, the check runs a single time, not six times.